**Letting a blocked agent try another approach**

When a security hook refuses something the agent attempts in the Long-Horizon Coding Agent Demo, the refusal reaches the agent as an error message, so it can change course. The mechanism is a structured dict that the Claude SDK hands back to the agent. In Anthropic's riv2025-long-horizon-coding-agent-demo repository, which is archived and no longer maintained, that dict comes from `_deny_response()`, a helper in `src/security.py`.